A developer at a travel itinerary builder has to reconnect all customers after the account that billed them was archived. Her plan is to loop over customers with the unlink endpoint tonight and notify them tomorrow.

Both halves of the plan need changing. The product uses Linked billing, a Claude API beta through which customers pay for Claude usage from their own Claude organization, and the archived account is the OAuth app's operator service account.

The unlink endpoint needs that archived account, so it can't do the job. Each linked customer must be unlinked in the Claude Console, which is the first recovery step, ahead of selecting a new service account.

Timing matters as well. A person with the Admin or Billing role at each customer has to link again, so she should agree on a time with those people before unlinking anyone.